# How to have a Claude Managed Agents session check a repository's links

Goal: a report on whether the links in a project's README files still load, where all links point to two known sites. Claude Managed Agents runs the agent in a sandbox defined by an environment config.

1. **Attach the material.** Add the project as a `github_repository` resource with its URL and, optionally, `mount_path` and `checkout`. The token comes at session setup. A list of links to skip can be uploaded through the Files API and attached as `{type: "file", file_id, mount_path}`, which is read-only.

2. **Enable one web tool.** The recommended baseline lists both web tools as disabled. Reading a URL is a named need for `web_fetch`, while nothing here requires finding pages with `web_search`:

   ```yaml
   type: agent_toolset_20260401
   configs: [{name: web_fetch, enabled: true}, {name: web_search, enabled: false}]
   ```

   Keep both entries explicit. A general-purpose job alone would not have justified enabling either.

3. **List the sites.** Put the two sites in the `allowed_domains` setting of `web_fetch`. If the environment's `networking` is `limited`, put them in its `allowed_hosts` too, and remember that this also opens them to the sandbox.

4. **Write the rubric.** An outcome pairs the deliverable with a rubric that the harness grades against and iterates on. Draft a starter from the goal and tune it afterwards. Criteria such as "every link appears once, with its file name" and "each link is marked as loading or not loading" are explicit and can be graded separately. "A good report" cannot. The pattern to imitate is "a CSV with a numeric `price` column per SKU".